Seth Hain, Epic's SVP of R&D, told Anthropic at "The Briefing: Enterprise Agents" that AI's usefulness had recently shifted. Going back 12 to 24 months, he said, AI helped only in segments of a workflow, such as a physician completing notes from an exam-room conversation or Epic staff finding information in a knowledge base. People still spent about the same total time and could not add truly new work. In the last eight to 12 weeks, he said, humans had needed to step in less often, leaving agents a contiguous block of work.